**Briefing: scope and tools of the Zoho People MCP connector**

*What it is.* The Claude Marketplace carries a listing for Zoho People, offered as an MCP connector and also called the Zoho People MCP Server. Its stated purpose is to let AI assistants, Claude among them, interact with employee and HR (human resources) data through natural language, which covers both accessing that data and managing it. The listing page has an "Add to Claude" link.

*What it covers.* By the listing's account, the connector can manage the following:

- employee records
- attendance
- leave
- timesheets
- HR-related information

*What tools it exposes.* A tool is a named operation that a connector makes available to an assistant. The Zoho People connector lists four of them, each beginning with the prefix `ZohoMCP_`:

```
ZohoMCP_executeTool
ZohoMCP_getFeatures
ZohoMCP_getSchema
ZohoMCP_listTools
```

*How the two lists compare.* The listing names five areas of data and four tools, and the two sets do not line up one to one. None of the four tool names mentions attendance, leave, timesheets or employee records. The listing presents the tools by name only, without a description of what each one does or which area of HR data it serves.